**Can our Owner kill the old CA now? The rollout is green. This is a Claude Enterprise MCP tunnel running on a CA and key we provided.**

A finished rollout isn't the signal. For a tunnel where you supplied the certificate authority (CA) and its key, the old CA stays active until a real tool call through the tunnel succeeds, and you run that test once every install serves the new certificate. When it passes, ask an Owner or Primary Owner to open the tunnel's page from **Organization settings > Tunnels** in claude.ai. Under **Certificates**, they revoke the entry that matches the old fingerprint you recorded at the start. Revoking earlier is risky, because requests fail immediately on any install that still uses a revoked CA.